"How will my script know the pairing worked?" asks a Python developer at a patent-search company that offers Claude to engineering firms on Amazon Bedrock. She wants something to check before moving on to the next firm.

The pairing is the Enterprise Frontier Safeguards (EFS) link between a firm's Bedrock project and its user profile, the record identifying that firm to Anthropic. A successful response has an ID beginning with `bewo_`. Because the Python SDK lacks a method for this beta endpoint, she uses `client.post` with an Organization Admin's credential:

```python
import os
import anthropic

client = anthropic.Anthropic()

profile_id = "uprof_011CZkZCu8hGbp5mYRQgUmz9"

link = client.post(
    f"/v1/user_profiles/{profile_id}/providers/aws/bedrock_workspaces",
    cast_to=object,
    body={
        "workspace_arn": "arn:aws:bedrock:us-east-1:123456789012:project/proj_abc123def456",
        "application_token": os.environ["APPLICATION_TOKEN"],
    },
    options={
        "headers": {"anthropic-beta": "user-profiles-bedrock-workspaces-2026-10-21"},
    },
)

print(link)
```

`APPLICATION_TOKEN` holds the project's application token from AWS. The value of `workspace_arn` has to be the project's ARN exactly as AWS returned it.